The `mcp__claude-artifacts__*` tools in Claude Code publish, update, and read artifacts, which are private, interactive pages on claude.ai. Claude can call them instead of the built-in `Artifact` tool. Permission rules carry over in that case: a bare `Artifact` rule, meaning the name written without parentheses, still applies to these tools when it is a deny rule or an ask rule.